**A teammate's `file_id` gives me "not found", but it works for her**

*She can use the file through the Claude Files API right now, so it clearly exists. Why do I get this?*

```json
{
  "type": "error",
  "error": {
    "type": "not_found_error",
    "message": "File `file_011CNha8iCJcU1wXNR6q4V8w` not found."
  },
  "request_id": "req_011CQFYcrRp7mCHLDsAYT8Qt"
}
```

That 404 has two meanings: either no file has that `file_id`, or you don't have access to it. Since her requests succeed, access is the likely explanation, assuming the ID was copied correctly. Files are scoped to the workspace they were uploaded in, so compare the workspace your API key uses with hers. The response carries a `request_id` identifying the failed call.